**Mic volume in the Zoom Video SDK for Linux: where's the setter?**

It's on the audio settings helper, one of three settings helpers that the Zoom plugin's singleton-hierarchy guide (anthropics/knowledge-work-plugins) lists for configuring audio, video and share settings:

```cpp
IZoomVideoSDKAudioSettingHelper* audioSettings = video_sdk_obj->getAudioSettingHelper();
audioSettings->setMicVolume(volume);
audioSettings->setSpeakerVolume(volume);

IZoomVideoSDKVideoSettingHelper* videoSettings = video_sdk_obj->getVideoSettingHelper();
videoSettings->setOriginalSizeMode(true);

IZoomVideoSDKShareSettingHelper* shareSettings = video_sdk_obj->getShareSettingHelper();
```

`getAudioSettingHelper()` returns `IZoomVideoSDKAudioSettingHelper`, which has `setMicVolume()` for the microphone and `setSpeakerVolume()` for the speaker. `getVideoSettingHelper()` returns `IZoomVideoSDKVideoSettingHelper`, shown with `setOriginalSizeMode(true)`. For share settings, `getShareSettingHelper()` returns `IZoomVideoSDKShareSettingHelper`. All three getters are called on the top-level SDK object, `video_sdk_obj`.